Seconds after triggering his first job, a hobbyist sees his issue marked as finished and is unsure whether to celebrate. He is trying out Anthropic's Long-Horizon Coding Agent demo, the archived AWS re:Invent 2025 project that turns GitHub issues into full-stack applications, and he has just started its "Agent Builder" workflow.

The deployment checklist in LEARNINGS.md gives a timing check for the first run, based on the issue's labels. The thing to watch for is the yellow `agent-building` label persisting beyond 30 seconds. If the label instead flips to the green `agent-complete` within 7 seconds, the checklist directs the reader to the debugging tip in Part 2 of LEARNINGS.md. His label changed inside that 7-second window, so Part 2 is where he should look next.